**What subject does a Kubernetes pod's token carry? I need it for Claude API federation.**

A projected service account token, the JWT that Kubernetes signs for a pod, builds its `sub` claim from the namespace and the service account name:

```
system:serviceaccount:<namespace>:<service-account>
```

Take a pod in the `inference` namespace whose spec sets `serviceAccountName: inference-worker`. Its token contains:

```
sub: "system:serviceaccount:inference:inference-worker"
```

The last segment comes from the Kubernetes service account that the pod runs as. This string matters for Workload Identity Federation (WIF) with the Claude API, because the federation rule you create for the workload matches against the `sub` claim, using the rule's `subject_prefix` field.